To understand how a model will perform on a team's own work, the test should consist of real-world tasks, graded at the level the team's people are held to. Domain experts who do the job can help write the tasks, the reference answers, and the rubrics, which is how the finance AI platform Rogo and the hedge fund Walleye Capital design their evals. Anthropic recommends this approach in "How to evaluate new models."